**The `Transcript` context in Claude Code keybindings**

`Transcript` is the Claude Code keybinding context for the transcript viewer, and it has two actions. `transcript:exit` leaves the transcript view and has three default keys: q, Ctrl+C and Escape. `transcript:toggleShowAll`, on Ctrl+E by default, toggles showing all content. That second action applies in the classic renderer only, because the transcript viewer in fullscreen rendering offers no show-all toggle.